**Q: We can't pin every agent individually on our Claude Tag gateway. What is the least we should still check?**

Require your organization at minimum. The README of the Claude Tag custom gateway sample (anthropics/claude-tag-wif-gateway-sample) gives this as the fallback when exact agent subjects cannot be pinned, and it names two ways to do it.

The first is to require your organization's prefix on the token's `sub` claim, which the sample supports through the opt-in `organization_principals` entry in its config. The second is to check the `iss` (issuer) claim together with the `tenant` claim, which carries your organization ID. The sample does not implement the `tenant` check, so of the two, only the subject prefix route is available in its code as written.